**Halfway through a long task, my Claude Managed Agents session is heading the wrong way. How do I change course?**

Work through the session event stream. In Claude Managed Agents (beta), it is the feature for sending events, streaming responses, and interrupting or redirecting a session while it runs. In the Python SDK, events are sent with `client.beta.sessions.events.send`, which takes the session ID and an `events` list.

If your application runs custom tools, an interrupt has a consequence to handle. A custom tool call can close before you've executed it, and your code should skip any call that closed that way instead of running it late.